During a demo, a drone-survey agent on Claude Managed Agents saved a map-tile service key into its flight notes. The developer edited the key out, yet an earlier snapshot of the note still contains it.

The notes sit in a memory store (public beta, header `agent-memory-2026-07-22`), where each mutation leaves an immutable memory version. Redaction scrubs content from such a historical version, and it is intended for leaked secrets, PII and user-deletion requests. In Python:

```python
client.beta.memory_stores.memory_versions.redact(version_id, memory_store_id=store.id)
```

Over HTTP the same action is:

```
POST /v1/memory_stores/{memory_store_id}/memory_versions/{version_id}/redact
```

For a secret that was already written, the remedy is to delete the memory and redact every affected version. Credentials never belong in a memory store, since memories are returned verbatim into later sessions; vault `environment_variable` credentials are the place for them.